Mei, a parent who studies in short bursts, faces both national and local law on her California exam. She starts a practice round without saying which she wants.

For students sitting a state-specific exam day (California, Louisiana, the Florida state essay, Virginia, the NY Law Exam and others), the `bar-prep-questions` skill in the Law Student plugin of Anthropic's claude-for-legal repository tells Claude to weight some sessions toward state content and to ask:

> You're sitting for California. Do you want this session to be (a) MBE-style federal/majority rule, (b) California-specific essay subjects (Community Property, CA Evidence, CA PR, CA Civ Pro), or (c) mixed?

Claude is told never to default silently to one. If Mei says "mixed" or doesn't answer, it is to generate a mix and label each question `[MBE / UBE default]` or `[CA-specific]` so she knows which body of rules governs.